"Financial Applications" is Notebook 2 of the Claude Skills Cookbook, Anthropic's guide to Claude's Skills feature, and its file is `notebooks/02_skills_financial_applications.ipynb`. It covers four topics: building financial dashboards with charts and pivot tables, portfolio analysis and investment reporting, cross-format workflows, and token optimization strategies. The cross-format workflow runs from CSV to Excel to PowerPoint to PDF.